**How to get the Computer Toolset Quickstart running**

These steps set up the Computer Toolset Quickstart from anthropics/claude-quickstarts, in which Claude operates a desktop over VNC.

1. Check the prerequisites. You need an API key in `ANTHROPIC_API_KEY`, Python 3.10+ or Node.js 20+, and an SDK with the computer toolset helpers: `anthropic` 2.0 or later (`anthropic.tools.computer`) or `@anthropic-ai/sdk` 1.0 or later (`@anthropic-ai/sdk/helpers/beta/toolsets`).

2. Prepare a throwaway desktop inside a sandbox. The README warns against using your own, because screen contents steer the model's next step and a focused terminal runs whatever is typed into it.

3. Start a passwordless VNC server on a screen of at most 1920×1200. TigerVNC's `Xvnc` is a single process with no other needs, and `-SecurityTypes None` disables its default password. Keep `-localhost`, since nothing else guards the server; from a container, publish only to loopback with `-p 127.0.0.1:5900:5900`.

```bash
apt install tigervnc-standalone-server
Xvnc :1 -geometry 1280x800 -depth 24 -SecurityTypes None -localhost -rfbport 5900 &
DISPLAY=:1 xterm -geometry 160x50 &
```

4. Install the dependencies for your language.

```bash
cd computer-toolset/python
python -m venv .venv && source .venv/bin/activate
pip install -r requirements.txt
```

```bash
cd computer-toolset/typescript
npm install
```

5. Override the defaults if needed: `VNC_HOST` is `127.0.0.1`, `VNC_PORT` is `5900` and `MODEL` is `claude-sonnet-5-5`.

6. Give it a task. Everything on the command line counts as the task. The Python script `run.py` answers `--help` itself, but the TypeScript script `run.ts` parses no options and passes `--help` to the model.

```bash
python run.py "Open a terminal, run date, and tell me today's date and time zone"
npm run start -- "Open a terminal, run date, and tell me today's date and time zone"
```